*The thinking probe returned 1 in our build, and so did the diff script. Same meaning?*

No, the two scripts use 1 differently. Both test preserved thinking, the Claude API check that binds `thinking` blocks to their conversation on models like Claude Fable 5.1.

`drop_block_probe.py` exits 0 when there is no break, 1 when a conversation was inconclusive, and 2 when at least one conversation broke. These codes are not ordered by severity, so don't read 1 as a milder 2. `prefix_diff.py`, which compares consecutive requests, exits 1 on any mismatch or chain break. For CI, skip the ranking and treat every non-zero exit from either script as the signal.